# Worked example: asking Claude for the time with a tool (Claude API, Python)

This example sends a question through the Claude API and offers Claude a tool for answering it. A tool is a function in your application that Claude can ask to have called. You describe each tool with a JSON schema and pass the schemas in the `tools` parameter of `client.messages.create()`. That parameter takes a list, so even a single schema goes inside square brackets.

In the Python code below, `client` is your API client, `model` holds the name of the model you are calling, and `get_current_datetime_schema` is the JSON schema that describes a function named `get_current_datetime`.

```python
messages = []
messages.append({
    "role": "user",
    "content": "What is the exact time, formatted as HH:MM:SS?"
})

response = client.messages.create(
    model=model,
    max_tokens=1000,
    messages=messages,
    tools=[get_current_datetime_schema],
)
```

## What comes back

A simple text-only response holds a single text block. When Claude decides to use a tool, the response has a different shape: the assistant message carries several blocks in its `content` list. This is called a multi-block message, and it typically contains two kinds of block.

- **The text block** is written for people. It explains what Claude is doing, with wording such as "I can help you find out the current time. Let me find that information for you".
- **The ToolUse block** is addressed to your code. It says which tool to call and what parameters to use.

For the request above, a tool-using reply would pair an explanation of that kind with a ToolUse block naming `get_current_datetime`. Code that reads `response.content` should therefore treat it as a list of blocks of more than one kind.